**`GET /changes` and its required parameter**

`GET /changes` is the Google Drive API v3 endpoint that fetches the changes made since a cursor. The cursor, a token marking a position in Drive's log of modifications visible to the user, is passed in the `pageToken` parameter. The endpoint reference in the google-drive plugin of `anthropics/claude-tag-plugins` marks `pageToken` as required on this call. An initial cursor comes from `GET /changes/startPageToken`.

```
GET https://www.googleapis.com/drive/v3/changes?pageToken=CURSOR
Authorization: Bearer ${GOOGLE_ACCESS_TOKEN}
```